Enabling a SIP phone through the Zoom Meetings API is a `POST` to `/sip_phones/phones`, operation `EnableSIPPhonePhones`, and a `GET` on that same path lists SIP phones as `ListSIPPhonePhones`. Changing or removing a specific phone requires its ID in the path: `PATCH /sip_phones/phones/{phoneId}` is `UpdateSIPPhonePhones`, while `DELETE` there is `deleteSIPPhonePhones`, the only one of the IDs that begins in lowercase. Together these four make up the SIP Phone tag in the Zoom plugin's `meetings.md` file in anthropics/knowledge-work-plugins.

```http
POST https://api.zoom.us/v2/sip_phones/phones
```